Toolset-wide defaults and per-tool exceptions are written side by side when defining a Claude Managed Agents agent in TypeScript. The defaults might read `{ enabled: true, permission_policy: { type: "auto" } }`, a policy under which calls can pause for approval (answered `deny` if nobody is watching). An exception looks like `{ name: "web_fetch", enabled: false }`. The former is the value of `default_config`, the latter is an element of `configs`, and both fields sit in the `agent_toolset_20260401` entry of the agent's `tools` array.